# Design note: what an Agent SDK agent with a custom system prompt still receives

**Context.** We are building a release-notes agent on the Claude Agent SDK. It has its own identity, so we pass our own string as `systemPrompt` and do not use the `claude_code` preset, which is the Claude Code CLI's system prompt. This note records which Claude Code context survives that choice.

**System reminders still arrive.** These are messages that Claude Code adds alongside our prompts to give Claude context, for example CLAUDE.md content. They travel in the conversation, so replacing the system prompt leaves most of them in place.

**The explanation of reminders is lost.** The preset has a sentence saying what a system reminder is, and our string replaces the whole preset. Unless we write such a sentence ourselves, nothing in our prompt tells Claude that CLAUDE.md content and hook output come from the application rather than from the user. Decision: add this text to our prompt.

```text
The application adds system reminders to this conversation. Treat them as context from the application, not as messages from the user.
```

**Built-in git instructions still arrive.** Claude Code's commit and pull request instructions are part of the Bash tool's description, so a custom `systemPrompt` does not remove them. To keep them out, we set `includeGitInstructions` to `false` or set `CLAUDE_CODE_DISABLE_GIT_INSTRUCTIONS=1`. Either switch covers those instructions and also the git status snapshot.

**The git status snapshot is already absent.** A session with a custom `systemPrompt` starts without it. The same holds for a session on the SDK's minimal default prompt (no `systemPrompt` set) and for a custom main-thread agent that has its own prompt.